An organization that registers a bucket it owns turns that bucket into External Storage, and activation comes after the storage passes verification. Registration and activation are separate entries in the Claude Compliance API activity feed: registering is `org_external_storage_created` and activating is `org_external_storage_activated`. Should the organization delete its External Storage, the feed shows `org_external_storage_deleted`. Each name can be used in the `activity_types[]` filter.